Buyers type words like a capacity, a material or a size when they look for a product, so a listing title should put those facts from the record up front and lose any filler that holds none of them. That choice of record facts is what search-friendliness means in catalog-listings, the listing-content skill that guides Claude as the merchant agent in Anthropic's GitHub repository anthropics/commerce-agents.